Code that relies on a default inherits whatever level the chosen Claude model happens to start from, and models do not all start from the same one. Stating the level in each Claude API request removes that dependence. When several levels are tried, the list is limited to those the model accepts in combination with the request's `thinking` setting. The setting in both cases is effort, which governs the model's token spending.